# How to Use Claude with Meeting.ai Before, During and After a Meeting

Meeting.ai is a Claude marketplace connector for recording, reading and sharing meeting notes with Claude. These steps arrange the example requests from its listing in the order of a meeting.

**Step 1: Connect the account.** Link Claude to your Meeting.ai account. The connection opens your meeting summaries, transcripts and visual notes to Claude. Access stops where your account's access stops, because Claude can view only the notes your Meeting.ai account can reach.

**Step 2: Prepare.** Ask Claude for a briefing that draws on an earlier decision. In the listing's example, the user wants to be briefed before a 3pm sync and asks Claude to find what was decided about pricing in last week's update.

**Step 3: Capture the meeting.** Have Claude dispatch the Meeting.ai notetaker to the call: "Send the Meeting.ai notetaker to my Google Meet and take notes". This step carries a condition, since sending the notetaker to an online meeting requires a subscription plan.

**Step 4: Review the outcome.** Request a recap: "Summarize the decisions and action items from my last meeting".

**Step 5: Produce follow-up work.** Two more examples turn decisions into deliverables. One asks Claude to create a slide based on the decision from yesterday's project standup meeting. The other reads: "Draft the follow-up email for my last client meeting, with decisions, owners and next steps".